`POST /v1/organizations/ip_allowlist` replaces an organization's IP allowlist through the Claude Admin API (beta). It has two required fields: `ip_ranges`, every range that the list should hold, and `ip_ranges_version`, taken from a read done first. This Python SDK call keeps two ranges and adds an IPv6 one:

```python
client = anthropic.Anthropic()

allowlist = client.beta.organization.ip_allowlist.update(
    ip_ranges=["198.51.100.0/24", "203.0.113.0/24", "2001:db8::/48"],
    ip_ranges_version="09b7842f4c2732d8848f1d4c2fa72b037903aaa8568c48d3db55a3c7bed395a8",
)
```